**Check the CLI version before hunting for a phantom change**

Nobody on the team touched a Managed Agents deployment, yet the sync command refuses it as though it had been edited. On an older Anthropic CLI, the likely cause is the tool itself. Run `ant --version`: in some releases earlier than 2.18.0, `ant apply` mistakes a field returned in the deployment's response for an edit. Installing `ant` 2.18.0 or newer resolves it. The field responsible is `async_tools`.